# Rollout review: where to turn on Amplitude in Claude Tag

**Proposal.** An admin has put the Amplitude connector, with a project API key and secret key, into a Claude Tag bundle, which applies nowhere until places are added to it. The plan is to add the whole workspace, on the reasoning that analytics keys only read data.

**Comment 1: the keys are not read-only.** Amplitude has no read-only option for a key pair, and the same pair can call write and user-deletion endpoints. Restrict the credential to `GET` requests before adding any place.

**Comment 2: the credential is Claude's, not the asker's.** Claude connects with its own credential, held for the organization. In any channel where the connector is on, it can answer questions about funnels, retention, event segmentation, cohort sizes and a user's recent activity. Even when limited to `GET`, it can read raw event export and individual users' event streams, so only channels whose members may see that data should have it.

**Comment 3: a place includes what lies beneath it.** A bundle applies in the chosen place and in every channel beneath it, so adding the workspace covers its channels. Unless all of them qualify, add individual channels. Under **Where it applies**, click **Add place**, choose the channel under **Where**, click **Add**, and finish with **Save changes**.

**Comment 4: the rate limit is shared.** Amplitude limits these REST APIs per project through a concurrent-request cap and an hourly budget, and queries covering more days or segments use more of it. Claude's queries spend the same budget as the project's other API clients. Tell channel members what to do when Claude reports HTTP 429: shorten the date range, remove a group-by, or ask again later.